**How to turn a Claude artifact into a Mac or Windows app**

"Install as app" is a beta feature of Claude for Mac and Windows that installs an artifact, a work output made with Claude such as a chart or webpage, as a desktop app.

**Check that the feature is available to you.** As announced on November 24, 2026, it was rolling out in beta on all plans, with these conditions:

- HIPAA-ready organizations and hybrid deployments can't use it.
- Team has it on by default, with full access (the permission level that lets an app run programs and change files) switched off.
- Enterprise has it off until an owner turns it on.

**To build a new app:**

1. Describe the app to Claude.
2. Try the result as an artifact.
3. Click "Install as app."

There is no packaging or signing step. The app runs on your Claude account, so you don't need an API key or a separate login.

**To install an artifact you already use:**

1. Update Claude for Mac or Windows.
2. Open the artifact.
3. Choose "Install as app" from the Share menu.

Not every artifact is eligible. The ones that can't be installed include Claude Docs, Slides, and Sheets.

**To open the app later**, you need to be online and signed in to Claude. An installed app won't open while you are offline or signed out.